Turning a draft recommendation on a prior authorization request into a documented decision takes several steps: load the Subskill 1 assessment, confirm or override its recommendation, issue an authorization number on approval or a denial rationale on denial, write the letter notifying the provider, and record a complete audit trail. Human professionals must review and confirm recommendations before they become final. In Anthropic's anthropics/healthcare repository, these steps make up Decision & Notification, Subskill 2 of the Prior Authorization Review Skill.